**Q: The only sample I have registers an S3 bucket, but my customer uses Google Cloud Storage. Do I need a different endpoint?**

No, the endpoint stays the same. To register a customer's Google Cloud Storage bucket for Enterprise Frontier Safeguards (EFS) on Claude Platform, send the same Admin API request, `POST /v1/organizations/external_storage`, and change one part: replace the `aws` `provider_config` with the `gcp` one used for registering a Cloud Storage bucket. Keep `user_profile_id` set to the customer's user profile ID. It can't be added later, and without it other customers' data can end up in the bucket. Authenticate with the credential for Cloud Storage requests, not the one for onboarding calls.